# Forum thread: keeping a calendar viewer from changing data

**Question.** I'm building a view-only assistant on the Claude Messages API with the MCP connector beta, which lets Claude call tools on a remote Model Context Protocol server. My `mcp_toolset` has no `default_config`. How do I block the risky tools, and can I freeze the tool list during a conversation?

**Accepted answer.** Use a denylist. Disabling write or destructive tools is the recommended setup for read-only assistants, and also when a human should approve state changes first. Leave the defaults alone and turn off tools by name:

```json
{
  "type": "mcp_toolset",
  "mcp_server_name": "google-calendar-mcp",
  "configs": {
    "delete_all_events": {"enabled": false},
    "share_calendar_publicly": {"enabled": false}
  }
}
```

Add an entry for each other write tool that your server has.

**Follow-up.** If I later add `"default_config": {"enabled": true}`, does that switch `delete_all_events` back on?

**Reply.** No. The tool-specific setting in `configs` outranks `default_config`, which in turn outranks the system defaults of `enabled: true` and `defer_loading: false`. Your `false` wins either way.

**Second answer, on freezing the list.** An MCP server can change its tools at any time. The toolset has an optional `tools` array for a pinned copy of the server's list, so that a server-side change doesn't alter what Claude receives partway through a conversation. It requires `mcp-client-2026-09-15` or `mcp-client-2026-11-21` as the beta header, and `mcp-client-2025-11-20` has no pinning. Send a single MCP header, because combining `mcp-client-2026-11-21` with another `mcp-client` header returns a 400 error. The one optional field nobody has mentioned yet is `cache_control`, an object that sets a prompt caching breakpoint for the toolset.